# When to write to your Anthropic account team about EFS

Several problems in Enterprise Frontier Safeguards (EFS) end with the Anthropic account team, but most have a check that comes first. This guide is for a platform on Claude Platform that offers EFS to its customers.

| Situation | Before you write |
| --- | --- |
| Registering a webhook endpoint returns 403 or 404 | Go through the documented organization webhook errors. Write if they don't explain yours. |
| A workspace with EFS on keeps returning a 400 approval error such as `human_review_exemption_not_approved` | Read the customer's `storage` and `human_review_exemption` features. Write if refusals persist a few minutes after both show `active`. If either is still `inactive` after a few minutes, use the next row. |
| A feature that the customer's approval covers stays `inactive` | Check whether you marked the customer while you had only the zero data retention (ZDR) terms. For any other cause, write, or contact the Anthropic sales team at https://claude.com/contact-sales if you have no account team. |

A mark made under only the ZDR terms also involves the account team, at a fixed point in a six-step move to EFS. Step one is yours: finish setting up your organization, EFS terms included. Step two is the account team's confirmation that you can mark this customer for EFS. Do nothing further until it arrives, because what follows ends the customer's ZDR. You then move the customer's ZDR requests to 30-day retention or pause them, remove the mark, mark the customer again, and check their status.